**With no thinking budget on Claude Sonnet 5.6, what controls how deeply it thinks? And what do I get if I set nothing?**

Effort is the control. On Claude Opus 5.6, Claude Sonnet 5.6 and Claude Opus 5.5, thinking is always on and a token budget returns a 400, so the Anthropic C# SDK setting to adjust is `OutputConfig.Effort`. If you leave it unset on these three models, the effort is `medium`.

That default differs from Claude Opus 5, which uses `high`. When you move C# code from Claude Opus 5 to one of the three models above without setting effort, the request goes from `high` to `medium`, so set `OutputConfig.Effort` explicitly if you want to keep the earlier level.